**Python: how do I get the ticket text into a Claude classification prompt?**

Write a function that takes the ticket as `ticket_contents`, and build the prompt as an f-string that places that value between `<request>` XML tags. A shortened version:

```python
def classify_support_request(ticket_contents):
    classification_prompt = f"""You will be acting as a customer support ticket classification system.

        Here is the customer support request you need to classify:

        <request>{ticket_contents}</request>
        """
```

The full `classification_prompt` also lists the valid intent labels, describes the output format (a summary in `<summary>` tags, then the label in `<intent>` tags), and includes a few examples. You then extend the function so that it sends this string to the Claude API as the content of a `user` message.